**Prompt engineering compared with fine-tuning**

Prompt engineering has two advantages over fine-tuning, according to the evaluation in the Claude Cookbook's Retrieval Augmented Generation (RAG) guide, published July 2, 2024 and built on the Claude Documentation. First, it preserves the model's general knowledge, whereas fine-tuning risks catastrophic forgetting, the loss of that general knowledge. Second, it is more effective at helping the model understand and use external content, such as retrieved documents.